A ticket-resale marketplace keeps an `error_kind` text column for Claude API calls that failed while writing event blurbs. The PHP developer already catches `APIStatusException`, the Anthropic PHP SDK's exception for classifying failed calls, but compares `$e->type` directly with a string and is unsure what to save.

The string sits one step further in, at `$e->type?->value`. The `?->` is PHP's nullsafe operator: if `type` is null, the expression evaluates to null instead of reading a property from nothing.

```php
try {
    $client->messages->create(...);
} catch (\Anthropic\Core\Exceptions\APIStatusException $e) {
    $errorKind = $e->type?->value;
    if ($errorKind === 'rate_limit_error') {
        echo "Rate limited\n";
    }
}
```

`"rate_limit_error"` and `"overloaded_error"` are two of the strings it yields, and there are others. The column should therefore accept any string, plus null, instead of only those two values.